**Reference passage: the Managed Agents session object**

When you create or fetch a session in Claude Managed Agents, the API returns an object describing one running agent instance inside an environment. Its key fields fall into four groups.

*Identity and state.* `type` is always `"session"`. `id` is the unique identifier and `title` is a human-readable label. `status` takes one of four values: `idle`, `running`, `rescheduling` or `terminated`.

*Time.* `created_at`, `updated_at` and `archived_at` are ISO 8601 timestamps, and `archived_at` is nullable. Archiving makes a session read-only and is irreversible. It differs from deletion, which permanently erases the session along with its event history, container and checkpoints.

*Configuration.* `environment_id` names the environment, and `agent` holds the agent configuration. `resources` is an array of attached files, repos and memory stores. `metadata` stores key-value pairs that you provide, up to 8 keys. `budget` is the spend cap, when one was set at creation.

*Measurement.* `usage` reports cumulative consumption and `stats` reports timing statistics. Both contain a field named `active_seconds`, and the two are defined differently:

| Field | Meaning |
|---|---|
| `usage.active_seconds` | Time with one or more threads running; overlap between concurrent threads counts once |
| `stats.active_seconds` | Sum of each thread's time |

Suppose two threads run side by side for the same 30 seconds and nothing else runs. The `usage` value is 30, while the `stats` value is 60.